Removing an app such as Slack or Gmail cuts off future access to it, but information from earlier conversations stays in memory. The disconnection can happen whenever you choose, for any app, and no app becomes connected unless you begin the connection. These rules apply to Claude Duet, Anthropic's research preview of Claude, which works with the connectors set up on your Claude account and is offered by invitation on Pro, Max, and Ultra plans in five countries.